The Analytics & Search Console Skills plugin from Automations.app includes setup work among its 20 skills for Google Analytics 4 (GA4) and Google Search Console. Its listing in the Claude plugin marketplace names six things it helps set up: tracking, GTM, consent, key events, sitemaps and indexing. The listing mentions these setup tasks in addition to the plugin's reporting and diagnostic tasks.